**Q: Which step of a trade study does Anthropic's manufacturing plugin think matters most?**

The sensitivity analysis. In the Claude for Manufacturing plugin, the trade-study-report skill has a reference file, `sensitivity-analysis.md`, whose title describes this step as "the most valuable part, and the most skipped." A trade study ranks options by weighted scores on several criteria, and the sensitivity analysis varies those weights to test whether the ranking holds. The skill, found in the anthropics/claude-plugins-official repository, makes two claims in that title: no other part of the study is worth more, and no other part is left out as often. It instructs Claude to run the step every time.